**The evaluator-optimizer workflow**

An evaluator-optimizer workflow is one of three patterns for structuring AI agent tasks that Anthropic describes in its article "Common workflow patterns for AI agents—and when to use them" (March 5, 2026). The other two are sequential and parallel workflows.

The pattern pairs two agents in an iterative cycle. The first agent, the generator, produces content. The second, the evaluator, judges that content against specific criteria. The generator then refines its work based on the feedback, and the cycle repeats until the output meets a quality threshold or the loop hits a maximum iteration count.

Anthropic calls the reasoning behind this split the key insight: generation and evaluation are different cognitive tasks. When they are separated, each agent can specialize. The generator focuses on producing content, while the evaluator focuses on applying consistent quality criteria.

Two conditions determine whether the pattern works, according to Anthropic. There must be clear, measurable quality criteria that an AI evaluator can apply consistently. The gap between first-attempt quality and final quality must also be meaningful enough to justify the extra tokens and latency that the loop consumes.

Anthropic suggests considering the pattern in three kinds of situation. One is code generation with specific requirements, such as security standards, performance benchmarks or style guidelines. Another is professional communications where tone and precision matter. The third is broader and covers any scenario where first-draft quality consistently falls short of requirements.